**Q: Quick check before I contribute to anthropics/anthropic-cli: my code goes in under Apache 2.0, yes?**

Yes. The CONTRIBUTING.md file of anthropics/anthropic-cli, the repository for the `ant` Claude Platform CLI, states: "By contributing to this repository, you agree that your contributions are licensed under the Apache License, Version 2.0". The agreement is tied to the act of contributing, so when you contribute to the repository you accept that license for what you provide. The same sentence points readers to the repository's `LICENSE` file.